The **API keys** page for Claude Platform on AWS lives in the AWS Console, and it is where keys for this platform are managed. To get one, open **Claude Platform on AWS → API keys**, click **Generate a key**, and copy the key value. The standard Claude Console at platform.claude.com issues keys for first-party API access, and those keys don't work with the Claude Platform on AWS endpoint.